**Is a session dead once it reports `tool_use_limit_reached_error`?**

*Our runbook for self-hosted Claude Managed Agents says to throw the session away and open a fresh one. That loses a lot of progress, so I'd like to script a recovery instead.*

Your runbook is stricter than it needs to be. The error ends the turn, and sending a `user.message` to the same session continues it. Scripting that recovery comes with a cost risk, though: if your client sends the message automatically, set a session budget, because without one the session can spend an unlimited amount. Take care with the unit when you set it. A Managed Agents budget's amount is in cents, so "500" means $5.